`FileUploadParams.builder().file(...)` receives a `MultipartField`, the class from `com.anthropic.core` that the Anthropic Java SDK uses for methods that accept files. Start with `MultipartField.<InputStream>builder()`, give it the content with `.value(...)`, a name with `.filename(...)` and a media type with `.contentType(...)`, then call `.build()`.

```java
import com.anthropic.core.MultipartField;

FileUploadParams params = FileUploadParams.builder()
    .file(
        MultipartField.<InputStream>builder()
            .value(inputStream)
            .filename("document.pdf")
            .contentType("application/pdf")
            .build()
    )
    .build();
```

Here `inputStream` is an open `InputStream` with the file's bytes.